Suppose a gateway at `https://mcp-gateway.example.com` accepted every properly signed token addressed to it from self-hosted Claude Managed Agents. Since any agent's author can request a token for that audience, the check would not separate one agent from another. The gateway should also require an access rule that allows the specific agent, and subagents need rules for their own IDs. The value to match is the agent's ID in the API, which the JWT holds in its `agent_id` claim.